**`session_name`**

`session_name` is a field in the stdin JSON of a Claude Code status line script. It uses the custom name set with the `--name` flag or `/rename` when one exists, and otherwise the AI-generated session title. The default display name, such as `my-app-3f`, doesn't populate it. When a session has neither a custom name nor an AI-generated title, the field is absent.

```json
{
  "session_name": "my-session"
}
```